Previous thinking blocks, meaning the thinking from earlier assistant turns, are kept by default by the Claude API on these models:

- Claude Opus 4.5 and later Opus models
- Claude Sonnet 4.6 and later Sonnet models
- Claude Haiku 5.5
- Claude Fable 5.2, Claude Fable 5.1, and Claude Fable 5
- Claude Mythos 5.2, Claude Mythos 5.1, Claude Mythos 5, and Claude Mythos Preview

On all of them, the retained blocks count toward the context window in the same way as any other input tokens.